**Self-test: early decisions in an eval for a Claude app**

An eval runs a Claude-powered app over a set of inputs, called cases, and grades the outputs. The runner is the script that does the running; a judge call is a model call that does grading.

**1. A product lead asks for one benchmark score covering the whole app. What is the first question to ask?**
Ask which use-case or feature needs a number first. Each eval covers a single flow, and a grand unified benchmark is not the goal.

**2. The app calls Claude through Foundry. A teammate offers judge code written for the first-party Anthropic API. Can it be used unchanged?**
No. The client class and model-ID format are specific to the provider, whether that is the first-party Anthropic API, Claude Platform on AWS, Amazon Bedrock, Vertex AI or Foundry. Everything written for the runner, judge calls included, has to match the provider that the app calls, here Foundry.

**3. An engineer wants to stub every tool because stubs are tidier. Is that the right starting point?**
It is not. Measuring real outcomes through the real entry point, the function, endpoint or script that produces the output that matters, comes first. Stubs are the fallback for flows that cannot be run safely or reproducibly.

**4. One flow takes a question and a PDF, while another takes a path to a docker image. Must their cases share a format?**
No format is imposed. The test is whether a case supplies all that its entry point consumes, be it a prompt string, a prompt with a PDF, a user profile, a conversation prefix, or an image path for an agentic environment.